**I'm writing a QA checklist for Linked billing. How long should testers wait before checking each Console number?**

The Claude Console figures for Linked billing, a beta feature of Claude Platform OAuth, update on three schedules:

- **Your app's spend this month against the cap**, on the customer's Linked platforms page: within about a minute.
- **Your app's cost and usage this month**, on that same customer page: every few hours.
- **Requests and Tokens for the profile**, on your own User profiles page: about once an hour, although a given request can take a few hours to appear.

Have testers use the spend-against-cap figure as the early check and return to the other two later. They need the Admin or Billing role in the customer's organization to open Linked platforms.